**Checking a saved report against today's numbers**

A finance report stored on Google Drive can fall behind what a dashboard shows now. To put the current figures into a presentation, a Claude Cowork user names the dashboards in the prompt, for example Looker for revenue and Delighted for NPS. Claude then opens each one in a new browser tab and takes the live values straight from it. The product that makes these dashboard checks possible is Claude in Chrome.